After submitting a plugin to a Claude Team or Enterprise organization's library, a member may get an email with an Owner's approval or denial. Nobody approves a submission of their own, though people with the ability to approve members' plugins can let their own plugin bypass the review. Owner decisions delivered by email are how publishing works when the organization's **Publishing** setting is **Requires review**.